# Code review: a membership cleanup job for the Claude Admin API

A pull request proposed a scheduled job that tidies membership through the Admin API, Anthropic's interface for managing organization members and invites in code. The company has both a Claude Console organization and a Claude Enterprise (claude.ai) organization. The author described the job in this outline:

```text
1. Send invites to upcoming hires with a 60-day expiry.
2. Remove departed admins from the Console organization; assume success.
3. Remove departed admins from the Enterprise organization the same way.
4. Generate a replacement API key for each app affected.
```

**Comment on step 1.** The 60-day expiry cannot be set. Organization invites last 21 days, and the period is fixed. Schedule invites so that people can accept inside that window.

**Comment on step 2.** A Console organization does allow admins to be removed by API when the credential is the right one, so the step is valid. Assuming success is the flaw. A few organizations get a 400 error on this request regardless of credential, and a failed removal leaves the admin's access intact. Check the response and raise an alert on failure.

**Comment on step 3.** Delete this step. In a Claude Enterprise organization, the API does not remove organization admins. The job should instead notify someone to do it in claude.ai organization settings (https://claude.ai/admin-settings).

**Comment on step 4.** Key creation is outside the Admin API. Replace this with a task for a person to create each key in the Claude Console.